A museum's visitor kiosk answers questions such as "When was this tapestry acquired?" by searching the collection's archive. After an upgrade from Claude Opus 5.5 to Claude Opus 5.6, the monthly bill climbs, and traces show the model opening many documents to answer a one-line question.

This matches a difference in working style. With search or document tools, Claude Opus 5.6 might read more than Claude Opus 5.5, and sometimes more than the task needs. When the extra reading raises costs, a prompt can keep its research focused. The kiosk's developer might add:

```text
Visitors ask short factual questions. Stop searching once an archive record answers the question.
```

The new prompt should go into new conversations only. That avoids editing earlier turns, which on Claude Opus 5.6 can return a "bound to a different conversation" 400 error by default.